**Multi-hop reasoning over a knowledge graph**

Multi-hop reasoning means answering a question by chaining several facts that never appear together in any one document. The Claude Cookbook guide "Knowledge graph construction with Claude" presents it as the payoff of building a knowledge graph, in which entities are nodes and typed relations are edges. Its example, drawn from a small corpus of Wikipedia summaries about the Apollo program, is "Which locations are connected to people who flew on Apollo 11?"